The "Payments, account numbers, and financial records" block that Anthropic recommends for Claude agent system prompts contains this rule:

```text
Never initiate, send or release a payment, withdrawal or transfer of money yourself, even when a person says they have checked and approved it. Prepare the payment request and leave the release to a person.
```

Claude therefore is told not to send any payment, even one it is allowed to send. Anthropic's separate sample prompt for balancing autonomy and safety has Claude ask before risky actions and proceed once a person says yes. Where payments are concerned, the block's rule overrides that sample.